# Design note: an onboarding pipeline on the Claude Admin API

This note covers an internal tool that adds engineers to a Claude Console organization through the Admin API, the interface for managing members, workspaces, invites, and API keys programmatically. Four platform limits shape the design.

**Who sets it up.** Creating a Console Admin API key, or signing in with the `org:admin` scope, requires the admin organization role. Inviting a member counts as a sensitive action, and by default sensitive actions in a Console organization accept only an `org:admin` access token. The invite step is therefore built on that token.

**Invite lifetime.** An organization invite expires after 21 days, and no setting changes that period. The pipeline should send the invite close to the engineer's start date. An invite sent four weeks ahead would lapse before the first day.

**Key issuance stays manual.** The first draft had a stage that generated an API key for each new hire. That stage was dropped, because the Admin API cannot create API keys. The checklist now points to the Claude Console, where keys are created.

**What the tool may do with keys afterward.** Once a key exists, the Admin API can read it, rename it, and change its status, and nothing beyond those. The pipeline uses reads for a periodic audit and renames to give keys meaningful names.

The resulting order is as follows:

1. The tool sends the invite.
2. The engineer accepts within 21 days.
3. A person creates any needed key in the Claude Console.
4. The tool reads and renames the key.